The variance flag threshold is a setting under `### Machining data` in the Claude for Manufacturing plant profile. A plant may defer choosing it during setup. In that case the profile records it as "15% - default, not plant-set", and every flag raised on that threshold says so. The deferred entry appears in the profile as this line:

```markdown
- **Variance flag threshold:** 15% - default, not plant-set
```